Keeping a local copy of a file that Claude produced takes a download, a read and a binary write in Ruby. Ruby's `File.binwrite` does the writing, and the data comes from the Claude Files API by way of `client.files.download(file_id).read` in the Anthropic Ruby SDK, where `file_id` is the generated file's ID.

```ruby
data = client.files.download(file_id).read
File.binwrite(path, data)
```

`path` stands for the location you choose. The Files API has left beta, and this code runs on SDK version 1.64.0 or later.